Two maintainers of an open-source changelog generator disagree in a pull request. One wrote the Go failure handling for its Claude API calls around numbers; the other finds names easier to read. The Claude API Go SDK supports either. After `errors.As` unwraps the `*anthropic.Error` that the SDK returns for non-2xx responses, code can test the numeric `StatusCode` field or the API error type name from the `.Type()` method.

```go
var apierr *anthropic.Error
if errors.As(err, &apierr) {
    if apierr.StatusCode == 402 {
        // billing problem, by number
    }
    if apierr.Type() == "billing_error" {
        // billing problem, by name
    }
}
```

Both tests match the same response, since `"billing_error"` is a 402, just as `"permission_error"` is a 403. `StatusCode` takes no parentheses, while `Type()` is a call. Transport-level errors fail the `errors.As` check and offer neither.